A recipe assistant suggested a soup two requests ago, and the user now types "Can I make it without onions?" For that question to be understood, the new Claude API request has to contain the soup suggestion and the user turns around it, placed in `messages` ahead of the latest question. Unless a message thread is in use, the API stores no earlier turns between calls. The name for this property is statelessness, and it is why TypeScript chat code resends the whole history.